# Questions and answers on advanced MCP authentication for Claude Code plugins

The answers below reflect the authentication reference in the plugin-dev toolkit's mcp-integration skill, which covers plugins that connect to Model Context Protocol (MCP) servers.

**Can I put a client certificate in the MCP configuration?**
Mutual TLS (mTLS), which some enterprise services require, is not directly supported there. The suggested workaround wraps the service in a stdio server that handles mTLS:

```json
{
  "secure-api": {
    "command": "${CLAUDE_PLUGIN_ROOT}/servers/mtls-wrapper",
    "args": ["--cert", "${CLIENT_CERT}", "--key", "${CLIENT_KEY}"],
    "env": {
      "API_URL": "https://secure.example.com"
    }
  }
}
```

**When is a `headersHelper` script worth writing?**
The `headersHelper` field names a script that prints headers as JSON. Four cases are listed for it: picking a tenant or workspace dynamically, time-based authentication, HMAC-signed tokens, and short-lived tokens that must be refreshed.

**My API wants signed requests. What does the sample do?**
The example `generate-hmac.sh` computes two values:

```bash
TIMESTAMP=$(date -Iseconds)
SIGNATURE=$(echo -n "$TIMESTAMP" | openssl dgst -sha256 -hmac "$SECRET_KEY" | cut -d' ' -f2)
```

It then outputs JSON with the headers `X-Timestamp`, `X-Signature` and `X-API-Key`, the last filled from `$API_KEY`.

**How can I see what happens during authentication?**
Run `claude --debug` and watch for sanitized authentication header values, OAuth flow progress, token refresh attempts and authentication errors. To test a Bearer token separately, use `curl -H "Authorization: Bearer $API_TOKEN"` against the server's endpoint, such as `https://api.example.com/mcp/health` in the example. The expected answer is 200 OK.